The probe in the baseline step of Anthropic's single-agent-loop-kit skill is a two-task trial run that proves three things a full run would otherwise discover twenty tasks in. It shows that the credential works, that the network or sandbox lets the app reach the model, and that the model accepts the app's requests. If the probe errors, the skill tells Claude to stop and sort the problem out with the person. Claude is not to try other models or request shapes on its own.